**Minimal tool class in the Anthropic Ruby SDK?**

New to this. I want Claude to be able to call my weather function. What does the class look like?

**Answer:** Inherit from `Anthropic::BaseTool` and supply three things. `doc "..."` describes the tool, `input_schema` attaches an `Anthropic::BaseModel` subclass that defines its arguments, and the `call` method holds your logic.

```ruby
class GetWeatherInput < Anthropic::BaseModel
  required :location, String, doc: "The city and state, e.g. San Francisco, CA"
  optional :unit, Anthropic::EnumOf[:celsius, :fahrenheit], doc: "Temperature unit"
end

class GetWeather < Anthropic::BaseTool
  doc "Get the current weather in a given location"
  input_schema GetWeatherInput

  def call(input) = ...
end
```

Replace the `...` with your own implementation. Don't drop the `input_schema` line, because a tool must specify its input schema. An instance of the class then goes into a request as `tools: [GetWeather.new]`.